**Three hosts, two ports: is that a valid connection string after upgrading?**

*Our database string for self-hosted Claude Managed Agents lists three hosts but only two ports. We're on a recent release, so I figure the string checks only affect old installs?*

They apply whichever release you upgrade from, and your string breaks one of them. The server starts only if each connection string gives either a single port or one port for each host, so three hosts need one port or three.

Check two neighbouring rules as well. The host must be named somewhere: in the string, in its PostgreSQL service file, or in the `PGHOST` variable. The username must not contain a `:`. Review every connection string in your database settings before you upgrade, and make the fixes in the new release's files.